**Time in a Pre-Meeting Prep: Windows, Snapshots and Artifacts**

The `/pre-meeting` skill in Anthropic's Claude for Financial Advisors plugin builds a client review prep document from several connected systems, and those systems relate to time in different ways. The advisor supplies a review timeframe (quarterly, annual or ad hoc), but the skill does not apply it everywhere.

Email is read over a window. The skill has Claude search Gmail or Outlook, for example, for correspondence with the household's email address, and the span follows the review: roughly the last 3-4 months for a quarterly meeting, about 12 months for an annual one, and whatever is appropriate for an ad hoc review.

The plan snapshot has no window at all. A planning platform such as MoneyGuide reports the household's plan as it stands right now. When the work is dispatched to a subagent, the skill has the dispatch state that fact where a window would normally go. It must not leave a blank, and it must not pass the review timeframe, because that would imply a lookback the planning platform doesn't have. The snapshot does carry one date, the plan's last-updated date, which dates the plan without saying what changed in it. Alongside it come net worth (total, assets and liabilities) and, only when the household has a plan, the probability of success and each goal's name, initial expense and start year.

Portfolio analytics introduce a third relationship to time. A platform such as BlackRock Advisor Center analyzes a saved portfolio, and the skill describes a saved portfolio as a point-in-time artifact that answers "how this looked then". Today's holdings answer "how it looks now". When the advisor has a real choice between the two, the skill has Claude state this trade-off in a line before listing the options.